**Q: If I add a new agent to Claude for Legal, I only need the cookbook directory when I want it deployed headless, correct?**

A: Correct. In Anthropic's Claude for Legal repository, a new agent is one markdown file placed in the plugin's `agents` folder. That file holds the scheduling frontmatter and the system prompt. The matching directory under `managed-agent-cookbooks` is the part you add if you want headless deployment, and it uses the same name as the agent.

```
<plugin>/agents/<name>.md
managed-agent-cookbooks/<name>/
```

The first path is the agent definition, and the second is the optional cookbook.